The chart container pattern in the build-dashboard skill, from the data plugin in Anthropic's knowledge-work-plugins repository, is the HTML that hosts a Chart.js chart. A `div.chart-container` holds an `h3.chart-title` heading and a `<canvas>` element with an id. The skill's chart functions take that id as `canvasId`, obtain the drawing context with `document.getElementById(canvasId).getContext('2d')`, and return `new Chart(ctx, {...})`.

```html
<div class="chart-container">
    <h3 class="chart-title">Monthly Revenue Trend</h3>
    <canvas id="revenue-chart"></canvas>
</div>
```